Each real-time quality update in the Zoom Meeting SDK for Windows answers four questions: which kind of media, how good the connection is, which user, and which direction. The media kind (audio, video or share) arrives as `MeetingComponentType type`, the rating as `ConnectionQuality level`, the user as `unsigned int userId`, and the direction as `bool uplink`, where true means sending and false means receiving. The Zoom plugin's Service Quality Monitoring example logs them with the lines below, where `typeStr` is a text label derived from `type`. These four values are the parameters of `onUserNetworkStatusChanged`.

```cpp
std::cout << "[QUALITY] User " << userId
          << " " << typeStr
          << " " << (uplink ? "send" : "receive")
          << " quality: " << level << std::endl;
```